# Interview rubric: explaining cache reads in Claude prompt caching

**Prompt for the candidate:** "A request to the Claude API marks a block with `cache_control`, making it a cache breakpoint. Describe how the platform decides whether anything can be read from the cache."

A complete answer contains four points.

1. **The search procedure.** The system computes the prefix hash at the breakpoint and looks for a matching entry. Failing that, it moves toward the start of the prompt block by block. The limit is 20 positions for each breakpoint, and the breakpoint counts as position one. After 20 misses it gives up, or picks up again at the next explicit breakpoint when there is one.
2. **The object of the search.** The lookback hunts for entries written by previous requests, and writes take place at breakpoints alone. A block that has never changed still gives no hit unless an earlier request set a breakpoint on it.
3. **Counting tool blocks.** On the Claude API, an unbroken run of `tool_use` blocks occupies a single position, as does an unbroken run of `tool_result` blocks. Many parallel tool calls in one turn do not by themselves push the prior entry out of range.
4. **Extending the reach.** Each extra breakpoint brings a separate 20-block window. In a 35-block request, a second marker at block 15 can find an entry there that the marker on block 35 cannot reach.

**Follow-up:** "When should that second marker be added?" A strong candidate says from the start, near the position that will matter, so that a write has accumulated there before it is needed.

**Mark down** any answer claiming that the system detects stable text behind a breakpoint and caches it.